A repeated unlink with backoff is the second way to recover from a `503` on the Claude API's `POST /v1/user_profiles/{id}/unlink`, used in Linked billing (Claude Platform OAuth, beta). It has two limits. Within a day of the first request it works, but it also ends any connection that the customer has made since. Past a day, it can return `200` with an empty list while not revoking what's left of the connections that the failed request ended. Those connections can keep OAuth tokens or billing access.